Zoom User Authorization OAuth, according to the Zoom plugin's OAuth flows guide, is user-controlled: users authorize access to their own Zoom account. It issues tokens per user, so every person who authorizes the app receives a separate access token and refresh token. The guide notes that tokens can be refreshed for as long as the refresh token remains valid. That lifetime varies, and about 90 days is common.